**Creating a project from the brand folder**

A project created from the brand source folder is the recommended setup in Claude Cowork for the person who maintains the brand system. The folder in question is the one on your machine that holds the guidelines PDF, the voice and tone doc and the tokens JSON, which Claude uses to build a brand skill such as /on-brand. Making it a project lets updates to the guidelines flow through.